**When the agent waits under async tools**

Async tools in Claude Managed Agents (beta) make the agent wait after two kinds of response: one that only starts scripts, and one that uses no tool. Three things end the wait: a script gives output, a script ends, or a message arrives. A call that becomes an MCP Task can also end it. There is no wait when a response that starts scripts is cut off or when a script fails to start, because the agent continues immediately in both cases.